A game studio has its own style checker for gameplay scripts. Today a programmer runs it by hand and copies the output into the conversation with the agent, and he would like the agent to request a check itself.

A custom tool in Claude Managed Agents (beta header `anthropic-beta: managed-agents-2026-04-01`) fits this. It is a tool that the developer describes and runs: the agent calls it, and when the call is allowed, the application executes it and returns the result. The declaration goes in the `tools` array of the JSON body sent over raw HTTP to `POST /v1/agents`. It has `"type": "custom"`, a `name`, a `description` and an `input_schema` written in JSON Schema:

```json
{
  "type": "custom",
  "name": "run_linter",
  "description": "Run the project linter on a file",
  "input_schema": {
    "type": "object",
    "properties": {
      "file_path": { "type": "string", "description": "Path to lint" }
    },
    "required": ["file_path"]
  },
  "permission_policy": { "type": "auto" }
}
```